**I keyed my thread map on `agent_name` and entries keep overwriting each other. What should the key be? Is there a phase field I could add to it?**

Use `session_thread_id`. In Claude Managed Agents (beta), threads of one workflow run (the execution of a program that an agent wrote to run many agents) can have the same `agent_name`, so the name doesn't identify a thread.

A phase won't work as part of the key, because no event or field says which phase a thread works in. Keep the two concerns apart: follow the run's progress through its phase events, `workflow_run.phase_started` and `workflow_run.phase_ended`, and tell threads apart by `session_thread_id`.